**I've always believed the `interleaved-thinking-2025-05-14` beta is required for any thinking between tool calls. We're moving to Claude Opus 4.6. Keep sending it?**

It won't do anything for you there. On Claude Opus 4.6 the beta has no effect, so extended thinking with `budget_tokens` doesn't interleave even when you send it. Only adaptive thinking lets Claude Opus 4.6 think between tool calls, so switch the request to adaptive thinking. The beta is equally inert on Claude models that reject thinking type `"enabled"` with a 400 error: those models interleave through adaptive thinking and need no beta at all. Your rule holds only for extended thinking on models such as Claude Opus 4.5 and Claude Haiku 4.5.